A plant's export folder may be empty, or it may lack just one expected file, such as a historian or quality export. Claude for Manufacturing treats the two cases alike: noting the shortfall on the gaps list is not enough, and Claude writes up what the missing export must contain before the run ends. That write-up fixes the fields with their types and units, then format, naming, landing path, cadence, window and handling of late records. Step 3 of the `onboarding` skill calls it the export request specification and points to `reference/interview.md` for details.